Code that awaits Promises when initializing a Zoom meeting in a browser is using the embeddable option of the Zoom Meeting SDK for Web, called Component View:

```ts
const client = ZoomMtgEmbedded.createClient();

await client.init({
  zoomAppRoot: document.getElementById('meetingSDKElement')!,
  language: 'en-US',
});
```

Callbacks, by contrast, are the style of the full-page option, Client View. The Zoom plugin's zoom-meeting-sdk-web skill, found among the partner-built plugins in the anthropics/knowledge-work-plugins repository, records the difference in the "API Style" row of its quick-reference table: "Callbacks" for Client View and "Promises" for Component View.